Every time Ingrid edits the prompt behind her museum's visitor Q&A tool, which runs on the Claude API, she types in the same five questions and judges the replies by eye. She suspects five questions tell her little, and her verdict shifts with her mood.

The evaluation-first approach to prompt development deals with both weaknesses. It is a systematic method in which the prompt is run through an evaluation pipeline, automated testing that scores it. The result is a set of objective metrics about the prompt's performance, gathered across a broader range of test cases than her manual routine covers.

Ingrid would run each draft through the pipeline, read the scores, and adjust the prompt based on them. She should expect more upfront time and some testing infrastructure compared with her five-question habit.